**Q: If a group's managed configuration sets where API requests go, will our other tools that call the API follow it as well?**

They won't. When you use a group's configuration to set where API requests go, that choice applies only to Claude Code. Other tools that call the API aren't affected by it.

A group configuration is a set of Claude Code server-managed settings assigned to one group of members under **Organization settings > Claude Code > Managed settings** on claude.ai, and Claude Code clients are what fetch it from Anthropic's servers. Group configurations are available on Enterprise plans, though not yet for organizations that have HIPAA enabled.